**When things happen: timing in Enterprise Frontier Safeguards access**

Getting access to Enterprise Frontier Safeguards (EFS), a beta offering on Claude Platform, involves several clocks. Some effects arrive at once, and some obligations come with a time limit.

*Possibly immediate.* Before you accept the terms, the Verification Portal (portal.anthropic.com) can ask how your company uses an organization, and your answer can take effect right away. **Internal use** means only your own team uses Claude, for example for coding help. **Customer use** means people outside your business use your product or service, and this holds even when it is free or when end users cannot prompt the model. A switch to **Customer use** ends access that is only for internal use and can block some requests.

*On acceptance.* The Compliance API turns on and starts recording activity. This applies to the accepting organization and to every other eligible organization linked to your Verification Portal profile. An organization linked afterward can get the Compliance API too.

*Program requirements.* The portal can ask you to confirm these commitments before you accept:

| Commitment | Time limit |
| --- | --- |
| Respond to an alert from Anthropic | Within 48 hours |
| Report back | Within 7 days |
| Internal use: separate traffic with workspaces | Within 2 weeks |
| Customer use: separate traffic with user profiles | Before you serve customers |

One further requirement comes with no stated period: your company uses phishing-resistant multi-factor authentication. If the scope of any requirement is unclear, ask your Anthropic account team or Anthropic support before accepting.